# Worked example: drafting test cases for a CSV Agent Skill

Priya has written an Agent Skill called `csv-analyzer` and wants to evaluate its output quality with evals, which are structured test runs. She opens `evals/evals.json`, the main file that an author writes by hand.

Her first decision is how many cases to write. She settles on two, within the recommended starting range of 2-3, because heavy investment makes little sense before a first round of results and the set can grow later.

Each case needs a prompt that a real person might type, a human-readable expected output describing success, and optionally the input files the skill works with. She deliberately makes her prompts differ in phrasing, detail and formality. Useful prompts run from the casual ("hey can you clean up this csv") to the precise ("Parse the CSV at data/input.csv, drop rows where column B is null, and write the result to data/output.csv"). Her first case is a carefully worded request for a revenue chart, so she makes the second one informal:

```json
{
  "id": 2,
  "prompt": "there's a csv in my downloads called customers.csv, some rows have missing emails — can you clean it up and tell me how many were missing?",
  "expected_output": "A cleaned CSV with missing emails handled, plus a count of how many were missing.",
  "files": ["evals/files/customers.csv"]
}
```

She writes no pass/fail checks yet. Those checks, known as assertions, come after she has seen what the first run produces.

Priya also does not prepare `grading.json`, `timing.json` or `benchmark.json` at this stage. They are produced during the eval process, whether by the agent, by scripts or by Priya herself.